# Decision guide: MCP authorization or URL mode elicitation?

The Model Context Protocol (MCP) specification 2026-07-28 has two mechanisms that can both involve OAuth, and they solve different problems. URL mode elicitation is a request from the server that directs the user to an external URL, outside the MCP client. It was introduced in the `2025-11-25` version and may change in future revisions.

**Does the MCP client need access to your MCP server?**
Use MCP authorization, the required OAuth flow between client and server. URL mode elicitation is not a substitute: an MCP server MUST NOT rely on it to authorize users for itself.

**Does your MCP server need access to someone else's service on the user's behalf?**
Use external (third-party) authorization. It is optional, runs between the MCP server and a third-party resource server, and begins with a URL mode elicitation. A typical trigger is the client calling a tool that depends on a third-party service for which the server lacks credentials.

**Does your server need a secret such as credentials or payment information for an external API?**
URL mode elicitation covers this too. The information bypasses the LLM context, the MCP client and intermediate MCP servers, which makes leaks through client-side logging and similar attack vectors less likely.

| | MCP authorization | External authorization |
| - | - | - |
| Parties | MCP client and MCP server | MCP server and third-party resource server |
| Status | Required | Optional |
| MCP server's role | OAuth resource server | OAuth client |

A server that uses external authorization holds both roles together. Toward the MCP client it is an OAuth resource server, and toward the third party it is an OAuth client.